**Everything that limits a short-term Bedrock API key, please**

*Writing a runbook for our Claude calls and I want the constraints in one place.*

A short-term Amazon Bedrock API key is a bearer token for calling Claude in Amazon Bedrock without signing requests, and three things bound it.

Time is the first: the key lasts up to 12 hours, or until the AWS session that generated it ends, whichever comes first. A session that ends after two hours takes the key with it. Place is the second: the key works only in the AWS region where you generated it. The third is permissions, which are those of the IAM identity that generated the key.